The settings screen of a note-taking app has a dropdown of Claude models, and its developer hopes to fill it by asking Azure's Claude endpoint for the current list at startup.

That plan depends on the Models API, which Claude in Microsoft Foundry does not support. Foundry supports most Claude features, but these are among those missing:

- Admin API
- Advisor tool
- Claude Managed Agents
- Compliance API
- Models API
- Message Batches API

For the dropdown, the app can keep its own list of deployment names, since a Foundry request passes a deployment name in `model`. In the new Foundry portal, deployments appear under **Build**, then **Models**. For any other feature the app might adopt, the **Availability** section of that feature's page shows whether Foundry supports it and with which hosting option.